Claude Sonnet 4's long context can be paired with two other features, according to Anthropic's announcement of August 12, 2025. Combining it with prompt caching lets users reduce both latency and costs, Anthropic said. The 1M token context window can also be used with batch processing, which Anthropic said brings an additional 50% cost savings.